**Q: Hi all! I'm pretty new to the Claude Compliance API. Our parent organization began moving to Centralized Management, and I'd love a timeline of the whole thing, like who got proposed as admin and when it wrapped up. What do I look for?**

Look for the activity type `parent_organization_centralized_management_setup_updated` in the feed at `GET /v1/compliance/activities`. It is recorded whenever a parent organization's Centralized Management setup changes. That covers the setup being started or abandoned, a change to its proposed administrators, its remaining organizations being force approved, and the setup completing. The `parent_organization_id` field names the parent organization whose setup changed (for example "parent_org_01HX..."), and `action` says which kind of change it was. Keep paging until `has_more` is `false`, because a page can hold fewer than `limit` activities and still have more after it.